**My plan for speeding up a Claude API workload: choose the model, then dial in effort, then decide on thinking. Any flaw?**

Yes: choosing the model first can lock out the best setup. Model, effort level and thinking setting form a single search space, so sweep them together on your eval and treat each combination of the three as one configuration.

The levers interact. A larger model at lower effort can beat a smaller model at higher effort on both axes, and the reverse can happen too. If you fix the model at step one and only then vary effort, you never see those cross-model comparisons. Which direction holds for your workload has to be measured, with your current setup running alongside as the baseline.